A teammate's cleanup commit, merged at lunch, reworded the tool definitions in an aquarium care advisor running on `claude-mythos-5-2`. Ongoing chats now fail the Claude API's prefix check, which rejects a thinking block when the content before it has changed. Some were kept alive with `"drop_block"` and have gained new turns since.

Because the edit is recent, rolling it back is an option. Putting back what the code changed makes the thinking from before lunch valid again.

The rollback has a side effect. Thinking that Claude produced after the commit now fails in its turn. The developer can either remove those newer blocks from the history or keep sending `thinking.block_binding.prefix_mismatch_behavior: "drop_block"`, with `thinking.type` set to `"adaptive"` and the beta header `anthropic-beta: thinking-binding-controls-2026-08-01`, on each later request in those chats.